**`/mylyn-sync`, `/analyze-performance` and `/docker-compose-up`**

`/mylyn-sync`, `/analyze-performance` and `/docker-compose-up` are the three names that the plugin-dev plugin's command-development reference holds up as good Claude Code plugin command names. The first carries a plugin-specific prefix, the second states a descriptive action, and the third has a clear purpose. Three names to avoid are listed beside them, each with its reason.

```
Good:
- /mylyn-sync          (plugin-specific prefix)
- /analyze-performance (descriptive action)
- /docker-compose-up   (clear purpose)

Avoid:
- /test               (conflicts with common name)
- /run                (too generic)
- /do-stuff           (not descriptive)
```